**Q: Page call returns success, pager shows nothing. What does the On-Call Kit do?**

It treats the page as failed. The `ONCALL.md` policy template in Anthropic's On-Call Kit has a paging state called "page unconfirmed", which applies when the page call returned success but the pager shows no incident within a short window. The template's placeholder for the window is 2 minutes, and the team sets the actual value.

Once the window passes, Claude is to handle it as page-failed and take the fallback path, which is the alerting option the team picked during the setup Interview for findings that cannot page. Both are noted in `paging-log.md`, where each state on the paging ladder gets a line.